# Design note: why some plugin eval graders show `scored: false`

`claude plugin eval` in Claude Code measures what a plugin contributes by running each case twice over: a with-arm that loads the plugin and a without-arm with an equal number of plugin-free runs. It reports both scores and their difference, `Δ` (with-arm minus without-arm).

## The problem

A check such as "the skill was invoked" cannot pass when the plugin is absent. If it counted, the without-arm would be dragged toward zero and `Δ` would look larger than the plugin deserves.

## The rule

In a two-arm run, Claude Code leaves such graders out of the score in both arms and marks them `scored: false`. They still appear in the with-arm, as pass/fail indicators only. The excluded set includes:

* each `tool_used` grader whose `tool` is `Skill`
* each `regex` grader with `target: mock_calls` and each `llm` grader with `focus: mock_calls`, provided every mocked MCP server in the case is one the plugin declares
* any grader the author marks `arm: with-only`

## When the rule doesn't apply

Three situations change the outcome. First, when all of a case's graders fall in the excluded set, they are scored normally, because otherwise nothing would remain to score. Second, a grader with `arm: both` is scored in both arms. That setting fits a "must not invoke the skill" check, written with `min: 0` and `max: 0`. Third, `--ablation none` runs only the with-arm and excludes nothing.

The third exception has a practical consequence: one suite can yield a different absolute score under `--ablation none` than in two-arm mode.